# Decision guide: what to write about a change in anthropic-sdk-typescript

A code change in the anthropics/anthropic-sdk-typescript repository can involve comments, docs, commit subjects and changelog entries. Its contributor guide, `CLAUDE.md`, settles each choice.

**Should this line get a comment?** Usually not. Write one only for a non-obvious why, and hold it to a line or two. If it would repeat the code, tell its history, record tracked work or mention what another SDK does, leave it out.

**Is it public API?** Then it gets a doc comment. When behavior changes, revise that comment and any Markdown guide on the feature.

**Could the explanation go in `README.md`?** No. Documentation goes on the docs site, and the README's single documentation link points there.

**Does the text say how the API behaves?** Before putting a statement like "the API rejects X" in a comment, an error message or a PR, verify it against the official API docs. Neither a third-party page nor a bug report counts.

**Which prefix does the commit subject or PR title take?** Follow Conventional Commits: `feat(scope):`, `fix(scope):`, `chore`, `docs`.

**Is the release breaking?** A `!` or a `BREAKING CHANGE:` footer says so, which means a major version, or a minor one below 1.0. Unless you are a maintainer, don't add either.

**Which type can a changelog entry use?** Pick from `feat`, `fix`, `perf`, `revert`, `chore`, `docs`, `style`, `refactor` and `build`. An entry typed `test` or `ci` fails CI with or without a `!`, because those are hidden commit types.

**Will users notice the change?** If so, it needs a changelog note even when it is a bug fix, so avoid a hidden type. Refusing input that was once accepted qualifies, and so does raising a different error type.